A chart from Claude's code execution sandbox that was downloaded as a signed PNG on the Claude API and later converted to JPEG no longer has its credential. The same loss follows a screenshot, a re-encode, or a pass through a metadata-stripping tool. An unsigned file therefore can't be taken as evidence that Claude had no part in it. Where the signed manifest, called a Content Credential, is still intact, any C2PA-compatible tool can inspect it, including the open-source command-line utility c2patool.